`tool_result` is the content block type that delivers a client tool's output in the Claude Messages API. It travels inside a message whose role is `"user"`. Its `tool_use_id` repeats the `id` of the `tool_use` block in which Claude requested the call, and its `content` can be a plain string. In Python, where `tool_use` is Claude's block:

```python
weather = "15 degrees Celsius, partly cloudy"
result_message = {
    "role": "user",
    "content": [
        {"type": "tool_result", "tool_use_id": tool_use.id, "content": weather}
    ],
}
```